Priya maintains a help-desk web app and has been asked to put a phone panel inside it, so agents can dial without leaving the ticket. Before writing anything she wants to know how her page and the embedded phone are supposed to talk to each other.

The partner-built Zoom plugin in the anthropics/knowledge-work-plugins repository covers this in its phone skill, with an example called the Smart Embed postMessage Bridge Pattern. It explains that the event and control flow of Zoom Phone Smart Embed is based on `window.postMessage`: Priya's page posts commands into the phone iframe and receives call events through a `message` listener on `window`.

The example names two things that reliability depends on. One is strict initialization order, which in practice means calling APIs only after the iframe readiness callback. The other is origin validation, which means acting only on messages from `https://applications.zoom.us`.